# Worked Example: From an Email to a Deck with Claude for Microsoft 365

This example follows an imagined analyst through a two-day task. It uses Claude for Microsoft 365, Anthropic's add-ins for Outlook (announced in public beta), Word, Excel and PowerPoint.

**Day one, morning, in Outlook.** The analyst asks Claude for Outlook to triage the inbox. Messages come back grouped by what needs the analyst's own response, what Claude can draft, and what is noise. One message that needs a response carries an attachment.

**Late morning, in Word.** The analyst opens the attachment in Word. Claude already knows what the sender asked for, and the same would hold had the attachment been opened in Excel. The analyst has Claude draft a memo in the team's template.

**Afternoon, in Excel.** The memo needs supporting analysis, so the analyst builds it in Excel with Claude. Because Claude keeps the full context of the conversation as it moves between Microsoft apps, the analyst does not restate the task. At the end of the day the analyst closes the sidebar.

**Day two.** Conversations persist with each file, so reopening the sidebar in the spreadsheet brings back the earlier exchange. The analyst can continue with the keyboard or by voice.

**Day two, later, in PowerPoint.** The analysis becomes a deck, again without a fresh explanation of the work.

The order here, Outlook to Word to Excel to PowerPoint, is the sequence Anthropic used to illustrate one conversation running across the four apps.